**Q: How do I see which members or models drive my organization's spend in Claude for Government?**

Open the **Breakdown** tab on your organization's **Analytics** page. Claude for Government release 2026.12.16.1 added this tab, in beta, to show usage and estimated spend by member, by product, or by model. It covered up to 31 days at a time, so a longer period, such as a full quarter, has to be viewed in several ranges. Keep in mind that the spend figures in the Breakdown tab are estimates and that the tab shipped as a beta feature.